**Inherited an agent built on the Claude API, first week on the job. Could someone give me a checklist for reading its loop with speed in mind?**

Answer these four questions as you read:

- How many model calls does a single task make?
- What happens between those calls, such as tools running?
- What does the model write? Count thinking as output too, not only the visible reply.
- What does the user see while all this goes on?

Check the request-building code as well, for what each call sends and whether it is cached. Each answer points toward different changes: many calls in one loop suggest prefetching or returning more per call, while slow tools suggest running independent read-only calls concurrently. Reading costs nothing, but it yields no seconds, so rank your findings as largest, medium or small.